**Make plugin: Claude Code only?**

It is not limited to Claude Code. The Make plugin's listing in the Claude marketplace names three places where it can be used: Claude Chat, Cowork and Claude Code. From any of them, the listing says, you can build, run and manage Make automations and AI Agents, connected to the apps and data they need. The listing also states that this happens "without switching tools," meaning the building, running and managing are done from Claude itself.